**How to Change or Clear a Memory Store's Description with curl**

This procedure edits the description of a memory store, a named container for agent memories, using the Claude API's beta Update a Memory Store endpoint, `POST /v1/memory_stores/{memory_store_id}`.

1. Find the store's ID, which has the form `memstore_...`, and put it in `MEMORY_STORE_ID`. It goes in the URL as the `memory_store_id` path parameter. Confirm that the store is not archived, since updating an archived store fails with HTTP status 400.

2. Write the new text. The `description` body parameter is an optional string or null and allows up to 1,024 characters.

3. Send the request to `api.anthropic.com`, with the field to change in the JSON body:

```bash
curl https://api.anthropic.com/v1/memory_stores/$MEMORY_STORE_ID \
    -H 'Content-Type: application/json' \
    -H 'anthropic-version: 2026-10-21' \
    -H 'anthropic-beta: agent-memory-2026-07-22' \
    -H "Authorization: Bearer $ANTHROPIC_API_KEY" \
    -d '{"description": "Notes kept by the release agent"}'
```

4. To remove the description instead, pass an empty string by changing the last line to `-d '{"description": ""}'`.

The endpoint lists three headers, all optional: `anthropic-version`, `anthropic-beta` and `anthropic-workspace-id`. Anthropic's examples send `anthropic-version: 2026-10-21` and `anthropic-beta: agent-memory-2026-07-22`, and the command above does the same. The API key travels as a bearer token in the `Authorization` header.

The body in step 3 has no `name` or `metadata`. Both are optional, as `description` is, and either can be added to the same request when the store also needs a new name or metadata changes.